Calling a directory `v1-better-prompt` looks like a helpful way to label an improved prompt in a `/claude-api build-eval` eval of a Claude app, but the report builder skips it without saying so. The same happens to `variant_a`. The descriptive wording should be moved to the first line of the variant's `change.md`, and the directory itself should be named exactly `baseline` or `v<N>`, such as `v1`.